One cause of `` `tool_result` blocks must come before other content `` is a standalone `user` message placed right before a late result. In the Claude Messages API, a late result is an additional `tool_result` block for an async tool call that first got a running result. When the text or image behind this 400 error lives in such a message, there are two remedies: move the content after the results, or drop it.

```text
Rejected: user message with text, then user message with late tool_result
Remedy 1: late tool_result, then the text
Remedy 2: late tool_result only
```